Some sensitive Claude Admin API requests can't be made with a key that has no user or service account behind it. Configuring a workspace's External Storage, editing an OpenTelemetry destination, and sending a `data_controls` request are among them. Enabling **Allow API keys to perform sensitive actions** on the Claude Console's Security page doesn't change this. The key type affected is the Console Admin API key, and an access token is the credential to use in its place.